Luis owns a two-person bike repair shop in Denver. He recently got access to Claude's message-style assistant and wonders whether there is an add-on aimed at businesses of his size. He has no idea which add-ons exist or which would suit a repair shop.

Claude Duet supports plugins, which are add-ons that you can bring into it. The small business plugin is one example, and it is an obvious one for Luis to look at. He doesn't have to identify the right option alone, because Claude Duet can suggest plugins that fit your work.

Claude Duet is a research preview, so features can change. It is available by invitation, from the waitlist or from a current user, on Pro, Max, and Ultra plans in the US, India, Indonesia, Brazil, and Japan. Enterprise plans don't have it yet.